Nobody has observed a scheduled run publish or update an artifact, so it remains unverified that an unattended session can do it. Only a run's own tool results can show that it published, and skills therefore make no such claim for a scheduled run. Anthropic's Claude for Manufacturing plugin handles the uncertainty through its pulse, which looks for the publish tools each time it runs and, finding none, delivers the page in the conversation along with a statement that the dashboard was not updated.